The /kb-article skill, part of the customer-support plugin in Anthropic's knowledge-work-plugins GitHub repository, drafts knowledge base articles from resolved support issues and common questions. On the question of where those articles belong, it tells Claude to arrange them in a category hierarchy that matches how customers think. The hierarchy it suggests has five top-level categories: Getting Started, Features & How-tos, Integrations, Troubleshooting, and Billing & Account. Each of them has subcategories underneath.